An endpoint administrator at a retail chain pushed a profile that manages Claude Desktop's configuration this morning. An hour later, a store analyst still managed to log in with a personal API account through the **Use your Claude API account** screen.

Timing explains it. Claude Desktop neither offers nor accepts the Claude API account sign-in on a device whose configuration is managed by an MDM profile, a registry policy, or the root-owned configuration file on Linux. A profile only takes effect the next time the app launches, though, and an app that was already running can go on offering and accepting that sign-in until then. The administrator should have users quit and relaunch Claude Desktop, then confirm that **Developer > Configure Third-Party Inference…** opens read-only on their devices.